**One `citations` setting per request for all search results**

`citations.enabled` must agree across every `search_result` block in a Claude API request. These blocks deliver your own citable content, and a request is valid in two states only: citations enabled on all of them, or disabled on all of them. A mixture results in an error. This pair is invalid together:

```json
[
  {
    "type": "search_result",
    "source": "https://docs.company.com/a",
    "title": "Guide A",
    "content": [{ "type": "text", "text": "First passage." }],
    "citations": { "enabled": true }
  },
  {
    "type": "search_result",
    "source": "https://docs.company.com/b",
    "title": "Guide B",
    "content": [{ "type": "text", "text": "Second passage." }],
    "citations": { "enabled": false }
  }
]
```